**Q: I copied a sample for the Zoom Meeting SDK on Linux and a method name doesn't match what's in my SDK's headers. I assume the headers win?**

Yes, go with the headers. The Meeting SDK Linux reference in the partner-built Zoom plugin for Claude (anthropics/knowledge-work-plugins) warns about this case in two places. It notes that specific methods and types may vary by SDK version, and it says reference samples may have outdated method names. It treats the SDK header files as authoritative and tells you to always verify method signatures there. When a sample and a header disagree on a name or a signature, change your code to match the header.